# How to download a local session transcript with cURL

This procedure applies to Claude Enterprise organizations using the Compliance API. A local session is a conversation that ran on a user's machine, in a product such as Cowork or Claude Code (coverage of some products is in beta). You need a Compliance Access Key with the `read:compliance_user_data` scope.

**1. Request the first page.** Put the session ID in the path of the messages endpoint:

```bash
curl --fail-with-body -sS \
  "https://api.anthropic.com/v1/compliance/apps/sessions/local/clls_01HxKpLmNoPqRsTuVwXyZaBc/messages" \
  -H "x-api-key: $ANTHROPIC_COMPLIANCE_ACCESS_KEY" \
  -H "anthropic-version: 2026-10-21"
```

**2. Read the three top-level fields.** `session` is an envelope whose `type` is `compliance_local_session`; it holds `id`, `organization_uuid`, `workspace_id`, `user`, `product_surface`, `created_at`, `updated_at`, and `tags`. `data` is one page of `compliance_local_session_message` records. `next_page` is the cursor for continuing.

**3. Follow the cursor.** Send the `next_page` value back as `page`, and finish only when `next_page` is `null`. You get 100 messages per page unless you set `limit`, which accepts up to 1,000. The response size limit can cut a page short, so a count below `limit` doesn't mark the end. Messages arrive oldest first; add `order=desc` for newest first.

**4. Look up the user's email separately.** The envelope's `user.email_address` is `null` in every messages response, since this endpoint doesn't resolve addresses. That `null` tells you nothing about whether the account was deleted. Take `user.id` and join it against the local session list endpoint or against `GET /v1/compliance/apps/sessions/local/{session_id}`.